When Claude has no `EnterWorktree` or `ExitWorktree` tool in a Claude Code session, or its calls to those tools are refused, the write block may be responsible. Claude Code drops both worktree tools, or rejects calls to them, once the block on file-tool writes outside the working directories is active. That block is the `permissions.blockWritesOutsideWorkingDirectories` setting, found in Claude Code v2.1.314 or later.